"Which permission does my bot actually need?" asks the developer of a Slack-style standup summarizer. The project owner will grant access, but only once the developer names something specific.

The bot calls Claude Models on Google Cloud (Google managed), the offering that Google operates as part of Agent Platform. There, the identity making the calls needs an IAM role, which is how Google Cloud grants permissions to an identity. The role must include the `aiplatform.endpoints.predict` permission.

One role that includes it is Agent Platform User, whose ID is `roles/aiplatform.user`. That role is an example, since the requirement is the permission itself and another role that includes `aiplatform.endpoints.predict` also satisfies it. The grant goes to whichever identity the bot uses to make its calls. Google Cloud's "Enable partner models" page has the details.